# Questions and answers: patent matters in the infringement-triage skill

The infringement-triage skill belongs to the ip-legal plugin in Anthropic's claude-for-legal repository. These answers cover its patent mode.

**What does the patent mode examine?**
It makes a claim-chart first pass, routed to the output structure of the `fto-triage` (freedom-to-operate triage) skill. It covers literal infringement and DOE (doctrine of equivalents), indirect and divided infringement, and invalidity defenses to consider.

**Will it say whether a product infringes?**
No. Claude is told to open every output with the unsoftened warning "This is a triage, not a finding of infringement or non-infringement," which the skill calls the plugin's loudest guardrail. An infringement conclusion, the skill explains, is a legal opinion needing an attorney's judgment on the facts, the claim or right scope, the relevant jurisdiction's law and the likely defenses.

**What arrives instead?**
A memo arrives with a directional flag list showing what favors the senior party, what favors the accused and what is mixed. Uncertain points are flagged for the attorney to decide. The work-product header is applied per role.

**What is the risk of acting without an attorney?**
The skill warns that unreviewed action (sending a cease-and-desist, refusing to stop, filing suit or deciding not to) puts companies on the wrong side of fee awards, Rule 11 sanctions and declaratory-judgment actions. For patents it adds treble damages.

**Where is the memo saved?**
It goes to the matter folder or the practice outputs folder. Matter workspaces are off by default for in-house users. When they are enabled, Claude loads the active matter's `matter.md` and writes to `~/.claude/plugins/config/claude-for-legal/ip-legal/matters/<matter-slug>/`. If no matter is active, it asks the user to run `/ip-legal:matter-workspace switch <slug>` or say `practice-level`. It never reads another matter's files unless `Cross-matter context` is `on`.